`usage.input_tokens` in a Claude API response counts only the tokens after the last cache breakpoint when prompt caching is in use. That matters for on-demand compaction (beta `compact-2026-09-04`), where your code estimates conversation size to decide when to request a summary. Add `cache_read_input_tokens` and `cache_creation_input_tokens` to the usual `input_tokens` plus `output_tokens`. In Python:

```python
usage = response.usage
conversation_tokens = (
    usage.input_tokens
    + usage.output_tokens
    + usage.cache_read_input_tokens
    + usage.cache_creation_input_tokens
)
```